Reordering at a beekeeping supply shop is handled by a Go agent that lets Claude check stock levels and supplier lead times. The owner worries that one odd request could keep the lookups going far longer than intended and asks whether a limit is built in.

The agent uses the Claude SDK tool runner (beta), the helper that runs tools when Claude calls them and sends the results back. It finishes by itself when Claude returns a message containing no tool use. A ceiling on the number of iterations exists only when the developer sets one. In Go that setting is `MaxIterations`. The same option is `maxIterations` in C# and PHP, `.maxIterations()` in Java, and `max_iterations` elsewhere. Once it is set, the loop ends at whichever comes first: a message without tool use, or the cap.